**Q: Strange one. My Claude Agent SDK agent used to ask users follow-up questions. I locked it down to `Read`, `Glob` and `Grep` so it can't change files, and now it never asks anything. I assumed asking questions was always on?**

It is on by default, but your restriction removed it. Claude asks clarifying questions by calling a tool, `AskUserQuestion`, and once you specify a `tools` array to limit Claude's capabilities, that array has to include `AskUserQuestion` too. Leave it out and Claude has no way to ask. Add it next to the read-only tools:

```python
tools=["Read", "Glob", "Grep", "AskUserQuestion"]
```

If you don't pass a `tools` array at all, you don't need to add anything for the tool to be available.